**Two vault credential types, two ways of staying out of the sandbox**

Vaults in Claude Managed Agents (beta) store secrets outside the sandbox, the place where `bash` and the file tools run. How that works depends on the credential type. An MCP credential never enters the sandbox at all, and the URL of the MCP server it is for is what limits it. An environment variable credential is handled differently: sandbox code sees a placeholder, and the secret itself remains outside.